Losing critical context when one agent hands work to another was a problem that Duvo, a startup automating retail and CPG operations, faced earlier in its development. Its current design assigns one capable agent to each job and gives that agent every tool it needs, so context holds across the whole operation. Ondrej Romancov, who leads product engineering at Duvo, marked the turning point as the adoption of the Claude Agent SDK.